# Design note: two layers of limits on the built-in browser in Claude Desktop on 3P

In Claude Desktop on third-party (3P), which sites Claude opens and which hosts a page contacts are separate questions.

**Sites Claude opens.** `builtinBrowserDefaultDomainPolicy` answers the first. Unset or `allow` leaves everything open apart from `builtinBrowserBlockedDomains`, for example `["example.com", "*.example.org"]`. `block` opens only `builtinBrowserAllowedDomains`, and from version 19.9903.0 a site on both lists stays blocked. Anthropic's site safety check overrides an allowed entry when it blocks a site, and loopback addresses such as `localhost` are outside the policy.

**Hosts a page contacts.** From version 20.3155.0, a page fetches images, styles, scripts, and data from any site not on the blocked list, and its scripts can send data there. Earlier versions under `block` load these only from allowed sites, so their hosts belong in `builtinBrowserAllowedDomains` until devices update.

`allowedEgressHosts` limits both loading and sending to named hosts, with these effects:

- Each listed host is always opened to Claude's shell commands and Web Fetch.
- Under `block` in 20.12914.0 or later, allowed sites remain open for both.
- Under `allow`, or `block` in earlier versions, the list also restricts the sites Claude opens.

Some connections opened by scripts go unchecked, so enforce the limit at your firewall or proxy too. On a Claude apps gateway and before 19.28495.0, the key is named `coworkEgressAllowedHosts`.

**Imported sign-ins.** Where `builtinBrowserDataImportEnabled` lets users import cookies, Claude acts on those websites as the signed-in user, within the site policy and safety check. A single sign-on session can come along and open your other websites. Sign-ins that would end when the other browser closes last 30 days. Turning the key off leaves imported cookies until they expire or the user clicks **Clear browsing data**.